`bar-prep-questions` is a skill in the law-student plugin of Anthropic's claude-for-legal GitHub repository. It generates bar exam practice in two forms, MBE questions or essay questions, and aims them at the student's weak subjects and bar jurisdiction. (The MBE is one of the three parts of the traditional Uniform Bar Exam.) The skill also keeps track of the questions a student misses and returns to the patterns it finds in them. Its description says to use it when a user says "bar prep", "MBE questions", "practice essay", or "test me for the bar".